**From brand colors to final review**

Whatever the document, the work begins with the brand's colors and fonts and then takes on the template structure that fits. The logo goes on the first page or slide, and formatting stays consistent from start to finish. The last two steps are a review against brand standards and a check for professional appearance. Anthropic's claude-cookbooks repository sets out this six-step sequence for Claude in its example skill `applying-brand-guidelines`.